SHA-256 is the minimum signature strength for certificates that you bring to a Claude Enterprise MCP tunnel. The rule, SHA-256 or stronger, appears in both sets of requirements. It covers the certificate authority (CA) certificate, and it also covers the server certificate in the case where you issue that certificate yourself. Meeting it on one certificate doesn't satisfy it for the other.